**Should skipped calls go through `tool_result` too?**

*After a failure, I was going to keep feeding the leftover calls to `browser.tool_result` and let it produce the "not executed" reply. Right approach?*

No. In Anthropic's manual loop for the beta browser toolset (Python and TypeScript SDKs), a skipped call never reaches `browser.tool_result`, or `browser.toolResult` in TypeScript, where `browser` is your driver. Calls after a failure are answered without being run, so the loop assembles the block by hand and moves to the next call:

```python
if failed:
    results.append(
        {
            "type": "tool_result",
            "tool_use_id": call.id,
            "toolset_name": call.toolset_name,
            "content": "Not executed: an earlier action in this turn failed.",
            "is_error": True,
        }
    )
    continue
```

Here `failed` records that an earlier call in the turn returned an error, and `results` collects the turn's `tool_result` blocks.